**Let members add their own plugins (Claude for Government)**

**Let members add their own plugins**, under Integrations on the Claude for Government **Config** page, lets members upload plugin files or have Claude create a plugin for them. The default is off, and the setting applies to Claude Desktop 1.37937.0 or later and to Claude Code. While it is off, it also narrows **Plugin sources**, the setting that chooses the marketplaces for Claude Code plugins. Plugins that members uploaded or created earlier stay installed.